**I have a thread ID from a Claude Managed Agents session. Can I stream its events with that ID alone?**

No, the URL needs two IDs. The beta Stream Session Thread Events endpoint in the Claude API has two path parameters, `session_id` and `thread_id`, and both are strings. The route nests the thread under its session: `GET /v1/sessions/{session_id}/threads/{thread_id}/stream`. The session ID goes first, after `/v1/sessions/`, and the thread ID follows `/threads/`. With shell variables, the full address on the Claude API looks like this:

```
https://api.anthropic.com/v1/sessions/$SESSION_ID/threads/$THREAD_ID/stream
```

Keep the session ID stored next to each thread ID so that you can build this path.